**What to run when `/restart` is unavailable in Claude Code**

If Claude Code refuses the `/restart` command, the replacement is run from the shell instead of from inside the session. Leave Claude Code first. At the shell prompt, enter `claude respawn --all`, including the `--all` flag. The refusal spells out these steps in its own text, which reads:

```text
Can't /restart here. Exit and run claude respawn --all
```